`ChannelMessage.Read.All` became a required permission for Teams chat search in the Microsoft 365 connector with Claude Desktop v2.26454.0 (2026-10-06), in third-party deployments. Without it, searches returned a message with a consent link. The remedy had three steps: grant Entra admin consent, then set Access (`scope`) to the permissions the connector already uses plus this one, and have users reconnect.